**An installer package that won't open from the app**

A Windows developer has just built an .msix package and tries to open it from Claude Desktop to install a test copy. The app refuses, and he suspects that his package is damaged.

The refusal is about the file type. On 2026-11-10, Claude Desktop v5.1231.0 changed file opening to refuse Windows file types that install or apply something at a double click. The refused types are:

- .msix and .appx, including their bundles and encrypted forms
- .msu and .ppkg
- .xbap, .gadget and .sct
- themes, styles and troubleshooter packs

His .msix file is on that list, so rebuilding the package in the same format won't change the result, and a bundle or an encrypted form of it is refused too.